The datapack-builder skill in Anthropic's investment-banking plugin (financial-services repository) contrasts two approaches to normalizing EBITDA. The Management Case includes all adjustments that management proposes and accepts the company's definition of "non-recurring", so its adjustments are more aggressive and it serves for understanding management's view. The Base Case, which the skill recommends for investment decisions, admits only clearly non-recurring items, applies higher scrutiny to recurring "one-time" charges and excludes speculative adjustments. It is more conservative and defensible to an investment committee.